Waiting for a container to exit before gathering results is the file-out step for one arrangement of self-hosted Claude Managed Agents. The matching file-in step comes at the start: the files the session needs are staged in a directory, and that directory is mounted as the agent's working directory. Both steps belong to the setup that uses a container that you start for each session.